Half of a crossword-clue generator's scripts kept working after its author switched to a browser sign-in, and the other half broke. The Python module that builds the client with no arguments runs fine. An older helper that looks up the key variable itself now finds nothing.

This is how `ant auth login` behaves. The command, part of Anthropic's `ant` CLI for the Claude API, stores an OAuth profile holding a short-lived token. Later `ant` commands and SDK calls pick that profile up automatically, so a bare client in the Python SDK works:

```python
client = Anthropic()
```

Scripts that read `ANTHROPIC_API_KEY` directly do not work after login, since the credential lives in the stored profile. The author can have the helper make its calls through a bare SDK client, which finds the profile without being handed a key.